A graduate student, Tobias, wants Claude to summarize what was said in last week's study-group call. He signed in to Claude with the Free plan and linked the Outlook.com address he has had since high school, but Claude can't open the written record of the call.

The limit comes from the account type. Claude's Microsoft 365 connector includes a tool named `read_resource` for reading content. When the connector is linked to a personal Microsoft account, which Free, Pro, Max, and Ultra plans allow, `read_resource` is still present but can't read three kinds of material: Teams content, SharePoint sites or pages, and meeting transcripts.

Tobias's request falls in the third category, so rephrasing it won't help. The same applies if he points Claude at a Teams conversation or a SharePoint page through that personal account.